Oskar's parser stops reading as soon as it sees that a control is off. He writes inventory scripts for a music streaming service and is surprised that a recently removed bucket for Claude on Google Cloud's Agent Platform still appears in the raw output.

A 200 response from the Claude API's Get Google-Managed Project Data Controls endpoint (`GET /v1/organizations/providers/google/projects/{project_number}/data_controls`, in beta, with `anthropic-beta: google-managed-data-controls-2026-09-01`, for a project his organization has proved it owns) has five top-level fields: `cmek` (customer-managed encryption keys), `project_number`, `storage`, `type` and `updated_at`. A disabled control can still list retired entries, so his parser should read `retired_keys` and `retired_buckets` too:

```json
{
  "cmek": {
    "retired_keys": [
      {
        "expires_at": "2019-12-27T18:11:19.117Z",
        "external_key_id": "ekey_01SDCCSbTxrXDpWc1phhtcfK",
        "region": "us"
      }
    ],
    "type": "disabled"
  },
  "project_number": "123456789012",
  "storage": {
    "retired_buckets": [
      {
        "bucket_name": "bucket_name",
        "expires_at": "2019-12-27T18:11:19.117Z",
        "project_number": "project_number",
        "region": "us"
      }
    ],
    "type": "disabled"
  },
  "type": "google_managed_project_data_controls",
  "updated_at": "2019-12-27T18:11:19.117Z"
}
```